If your answer to a Safety Case leaves Anthropic needing further information, the follow-up comes after the case has been answered and takes one of two forms in the Enterprise Frontier Safeguards beta. (A Safety Case is flagged activity that your own team reviews.) Someone from your Anthropic account team may get in touch. Alternatively, Anthropic sends a message that you can poll for, known as a Safety Notice.